`Conversations affected`, `First-break turn` and `Reasoning lost (turns)` are the three damage measures that a preserved-thinking migration attaches to each cause of broken thinking. A cause is an edit to already-sent content that invalidates later `thinking` blocks on Claude API models such as Claude Fable 5.2 or Sonnet 5.5+. Of the three, reasoning lost, counted in turns, is the one that sets the ranking of the causes.